Slack is one of the platforms covered by the search-strategies reference of the discover-brand skill in Brand Voice, Tribe AI's plugin for Claude Cowork. The reference advises starting with the #brand and #marketing channels, because those are the most likely to contain brand discussions. It then points to pinned messages, since teams often pin brand guidelines and decisions, and to brand discussion threads, which give context on how the brand evolved.